**Q: I'm about to change how the Browser Use Demo in claude-quickstarts sets up its Streamlit state and checks credentials. Which tests exercise those helpers?**

Look at `test_streamlit_helpers.py`. The test README for Anthropic's Browser Use Demo names three functions that this file tests. `setup_state()` is tested with both fresh and partial initialization. `get_or_create_event_loop()` is tested with various loop states. `authenticate()` is tested with different providers and key states.

The file also covers environment variable handling when variables are present, missing or invalid, lambda evaluation in state initialization, concurrent access and thread safety, and error recovery scenarios. The README counts about 150 test cases in it. For the change you describe, the tests of `setup_state()` and `authenticate()` are the most directly relevant.